# Code review: a `get_alerts` handler in the MCP Kotlin SDK

**Context.** This change to a Kotlin Model Context Protocol (MCP) weather server rewrites the handler of `get_alerts`, the lambda that follows `server.addTool(name = ..., description = ..., inputSchema = ToolSchema(...))`. The lambda executes the tool and has to produce a `CallToolResult`. The helper `httpClient.getAlerts(state)` returns a `List<String>`.

**Submitted draft**

```kotlin
{ request ->
    val state = request.arguments?.get("state")?.jsonPrimitive?.content ?: ""
    val alerts = httpClient.getAlerts(state)
    CallToolResult(content = alerts.map { TextContent(it) })
}
```

**Comment 1: the argument lookup is correct.** A handler finds its input in `request.arguments`. The chain ending in `jsonPrimitive?.content` yields a string. A numeric parameter ends in `doubleOrNull` instead, as in `request.arguments?.get("latitude")?.jsonPrimitive?.doubleOrNull`. Either chain can evaluate to null.

**Comment 2: the missing value is hidden.** Falling back to `""` sends an empty state code on to the helper. Report the problem instead: leave the lambda early with the labelled `return@addTool`, explain the error in a `TextContent`, and set `isError = true`.

**Comment 3: keep the final line.** A success is a `CallToolResult` whose `content` lists `TextContent` items, and mapping over the strings gives each alert its own item.

**Requested version**

```kotlin
{ request ->
    val state = request.arguments?.get("state")?.jsonPrimitive?.content
        ?: return@addTool CallToolResult(
            content = listOf(TextContent("The 'state' parameter is required.")),
            isError = true,
        )

    val alerts = httpClient.getAlerts(state)
    CallToolResult(content = alerts.map { TextContent(it) })
}
```

**Comment 4: no `println()` for debugging.** The server communicates over STDIO, where output on stdout corrupts the JSON-RPC messages and breaks the server. Use a logging library that writes to stderr or to files.